# How the local Microsoft 365 connector works in Claude Desktop on 3P

Claude Desktop on 3P offers Microsoft 365 access through a remote connector or a local one. The local connector is a Microsoft 365 server that the app runs as a process on each user's own device. A user signs in to Microsoft Entra on that device, and the server sends its requests to Microsoft Graph from there.

Microsoft 365 data and tokens never travel through Anthropic's infrastructure under this arrangement. The content still leaves the device by another path: anything Claude reads joins the conversation, and the conversation goes to the organization's inference provider.

The server ships inside Claude Desktop, so a device needs no extra installation. It stays inactive until managed configuration turns it on, and an individual user has no way to add it.

Two setup requirements follow from calling Microsoft directly.

**A dedicated identity.** The local connector needs its own Microsoft Entra public client app with Microsoft Graph permissions. The desktop client app registered for the remote connector must not be reused. That app is consented only for the connector's own scope, so its tokens reach nothing but the connector service. Granting Graph permissions to its client ID would let every token issued for that ID read Microsoft 365 data directly, across the whole tenant.

**Direct network paths.** Beyond the base egress hosts, each device needs outbound HTTPS to `login.microsoftonline.com` for Entra sign-in, `graph.microsoft.com` for the Graph data APIs, the tenant's SharePoint and OneDrive hosts for file downloads, and `*.svc.ms` for PDF versions of Office documents. GCC High and DoD deployments replace the first two with `login.microsoftonline.us` and `graph.microsoft.us` (`dod-graph.microsoft.us` for `us-gov-dod`).